**Our analytics channel needs Snowflake through Claude Tag, but no other channel should have it. What's the cleanest way to set that up?**

Start from the channel's own page instead of the **Claude's connectors** tab. With the Owner role or the Claude Tag Admin permission, go to Organization settings > Claude Tag, select the **Channels** tab under **Claude's access**, and open the channel's page. A workspace's page works the same way. Click **Add** under **Claude's access** and select **Connector**. On the dialog's **Connectors** tab, pick Snowflake under **Connect new**, or **Custom connector** for a service that isn't listed, and click **Continue**. Enter the credential from the service's dedicated account for Claude and click **Connect**. The credential is added to that channel only.